A steel fabricator's developer calls the Admin API directly from a low-code workflow tool and needs every invitation its Claude Enterprise (claude.ai) organization has sent. He tries adding a page number, the habit he brought from other services.

Invite lists and member lists page by ID instead. A request carries `limit`, which defaults to 20 and can be as high as 1,000, plus at most one of `before_id` or `after_id`. Sending both together is not allowed. Each response includes `first_id`, `last_id` and `has_more`.

To walk through the list, the workflow copies `last_id` from one response into `after_id` on the next:

```
GET /v1/organizations/invites?limit=1000
GET /v1/organizations/invites?limit=1000&after_id=<last_id>
```

It repeats until `has_more` is `false`. The same loop works for `GET /v1/organizations/users`, but not for group or custom-role lists, which use a cursor.